To catch malformed calls early, an engineer on a radio station's playlist system writes a validator that rejects any shell request from Claude lacking a command string. It works for days, then blocks a perfectly valid call. The rule for the Claude API's bash tool (`bash_20250124`) has one exception that the validator missed.

Claude sets two possible input fields. `command` holds the bash command to run:

```json
{
  "command": "ls -la *.py"
}
```

It is required unless Claude uses `restart`, an optional field that asks for the bash session to be restarted:

```json
{
  "restart": true
}
```

The second input has no `command` and is still legitimate. The validator should look for `restart` first, pass that case to the code that restarts the shell, and insist on `command` for everything else.